Before a Claude Managed Agents (beta) session starts, its agent and its environment are created separately and their IDs are stored. The recommended route is version-controlled files synced with `ant apply`; creating them in setup code is the alternative. The session request then refers to both by ID. In Rust, those references are `.agent(&agent_id)` and `.environment_id(&environment_id)` on `SessionCreateParams::builder()`.

```rust
let params = SessionCreateParams::builder().agent(&agent_id).environment_id(&environment_id).build();
```